"Reduce and inventory what you expose" is a recommendation in Anthropic's "Preparing your security program for AI-accelerated offense," built on two principles. The first is that "you cannot defend systems you don’t know about." The second is that "the smaller the exposed surface, the less there is to attack." Anthropic advises maintaining a current inventory of every internet-facing host, service and API endpoint. Since attackers can run automated reconnaissance, the inventory should be at least as accurate, and the listed systems should be included in pentests and red-teaming.